**CSV rows, and no "Here is your data" line**

A reporting script calls Claude Opus 5.6, which returns a 400 error for a prefill (a final `assistant` message), and it wants comma-separated rows with no introduction. Neither wish involves a JSON schema, so both go in one place. The script describes the row format and asks for a direct answer in the system prompt, the Messages API's `system` field. Since such an instruction offers no guarantee about the opening, unlike a prefill, the script inspects the response's text before parsing it.